**SSPM checks, remediation, and AI agent visibility for Claude**

SaaS security posture management (SSPM) checks for Claude, together with remediation and visibility into AI agents, come from Grip Security's integration. Grip builds on the Claude Compliance API, which Anthropic makes available to Claude Platform customers and Claude Enterprise plans. On Claude Enterprise, only the Primary Owner can enable the API. The Primary Owner can create a key covering every linked organization, while Owners can create keys limited to their own organization.